**Q: Is there a special schema for tools defined inside a Claude system message? I figured only custom tools were allowed.**

No new schema is needed, and custom tools aren't the only option. Under the Messages API's `inline-tools-2026-09-15` beta, a `tool_addition` block in a `role: "system"` message holds a `tool` object of type `tool_definition`. Its `definition` field takes the same kind of object you would place in the `tools` array. That can be a custom tool or an Anthropic-defined client or server tool. Its ordinary configuration comes along too, `cache_control` and `defer_loading` included, though a deferred definition can't carry `cache_control`. The computer use and browser use tools are excluded while the feature is in beta: defining either in a message returns a 400 error.